Two developers on Windows compare notes about an older Claude Code install. Elena's `claude --resume <session-id>` stopped with a bare `Failed to resume session <session-id>`. Jonas, running a script with `-p`, saw only this:

```text
Failed to resume session: EBADF: bad file descriptor, read
```

Before Claude Code v2.1.282, these were the two forms of the Windows EBADF failure, where a session's saved transcript file opens normally but reading it fails, and neither came with an explanation. From v2.1.282, Claude Code adds a message suggesting that security, encryption or endpoint-management software may be intercepting file reads. For that failure, the remedy is to exclude the transcript folder (`%USERPROFILE%\.claude\projects` by default, or the directory `CLAUDE_CONFIG_DIR` names) from such software, or allow Claude Code in it, then resume again.